Two dollars less per million input tokens and ten dollars less per million output tokens is a 20% reduction from the $10 / $50 rates of Claude Mythos 5.1, the model limited to verified organizations. At $8 / $40, five headline specifications stay equal: a 1M-token context window, 128K maximum output, adaptive thinking that is always on, a default effort of `high` on the Claude API, and a June 2026 reliable knowledge cutoff. The model at that lower price is Claude Fable 5.2.